During a live product demo rehearsal, a sales engineer wants quicker replies from Claude Code and gets a notice about speed. The feature involved is fast mode, which goes with the `/fast` command and depends on the model and the region.

Two messages relate to Opus 5.6 and fast mode:

```
<model> runs at standard speed · /fast switches to <model>
Staying on <model> for fast mode
```

The first names the model running at standard speed and the model that `/fast` would switch to.

On Agent Platform, `Fast mode needs Vertex region` concerns the use of fast mode on that platform, and it points at the region.

One more fast mode error names a specific model:

```
'claude-opus-4-8' does not support the `speed` parameter
```

The engineer reads the notice for a model name or a region to tell which dependency applies.